**Overriding the file read token limit in Claude Code**

Claude Code applies a default token limit to file reads, and that default does not have to be kept. On January 7, 2026, version 2.1.0 gave users a way to override it from the environment. Anyone who needs a different file read token limit uses the environment variable called `CLAUDE_CODE_FILE_READ_MAX_OUTPUT_TOKENS`.

```
CLAUDE_CODE_FILE_READ_MAX_OUTPUT_TOKENS
```